**Look first: a checklist for risky steps on a Claude Enterprise MCP tunnel**

Each item pairs an action on an MCP tunnel stack with the check that precedes it. Kubernetes commands assume the install name `mcp-tunnel`, and research preview tunnels need release 3.0.0 or later.

**Before installing a chart or image,** confirm that cosign verification passed. A failed release is not installed or run. For `tuf refresh failed`, open access to `tuf-repo-cdn.sigstore.dev` or verify on another machine.

**Before clearing a failed Argo CD setup sync,** read and correct the error, because the cleanup deletes the Job's log:

```bash
kubectl -n mcp-tunnel logs job/mcp-tunnel-setup
kubectl delete job,sa,role,rolebinding,netpol -n mcp-tunnel \
  --field-selector metadata.name=mcp-tunnel-setup
```

For an object that stays after the delete, remove its `argocd.argoproj.io/hook-finalizer` finalizer, for example with `kubectl edit`.

**Before renewing the server certificate,** settle three points:

- Is `data/` intact on Docker Compose? If all of it was lost, which Docker can report as `bind source path does not exist`, recreate the data directory first.
- Who issues the certificate? The setup component's renewal steps are for certificates that it issues, run in the cluster or on the first Docker Compose host. Renew your own certificate yourself. An added host receives a copy, after the first host renews if it needs to.
- Did the last setup run fail? If so, run setup again.

**Before deleting a manual Helm renewal Job,** wait for it and read its log:

```bash
kubectl -n mcp-tunnel create job renew-now --from=cronjob/mcp-tunnel-cert-renew
kubectl -n mcp-tunnel wait --for=condition=complete job/renew-now --timeout=120s
kubectl -n mcp-tunnel logs job/renew-now
kubectl -n mcp-tunnel delete job renew-now
```